**What a team needs before an agent runs in its pipeline**

An organization whose model traffic has to remain on its existing cloud agreement can reach the model through Amazon Bedrock, Microsoft Foundry, or Vertex AI; otherwise the API works. To reach deployment targets, the agent uses MCP servers, and its jobs run under a sandbox profile without standing production credentials. Launching the agent takes either the claude-code-action on the CI platform or any runner that can execute `claude -p`. Together these make up the setup for running Claude Code in CI/CD.